The recipe-costing tool at a bakery chain runs on a server in the head-office network, where nothing is reachable from the internet. Its developer wrapped it in an MCP (Model Context Protocol) server so that Claude could use it, and his stopgap plan is to forward a port on the office router.

MCP tunnels on Claude Platform remove the need for that forwarded port. A connector called cloudflared runs inside the private network and dials out, and Anthropic's back end sends MCP requests back over that open connection to the server. No inbound port is opened.

The feature is in research preview, so his first step is to request access at https://claude.com/form/mcp-tunnels. An organization on Claude Enterprise should follow the separate documentation for MCP tunnels in Claude Enterprise instead.